**Q: One of my custom Claude API tools should stream its input fine-grained while the rest stay as they are. Is that all-or-nothing?**

No, the choice is made tool by tool. Add `eager_input_streaming` to the definition of the tool you care about:

```json
"eager_input_streaming": true
```

A value of `true` enables fine-grained input streaming for that tool. A value of `false` keeps standard buffered streaming, which you can set on your other custom tools to make the intent explicit.

The property is limited to user-defined tools. Anthropic-provided tools don't accept it, whether they are server tools such as web fetch or client tools such as memory. On the wait tool (`wait_20261101`), sending it results in a 400 error.